Kofi tests releases for a language-learning app hosted on Railway. The team keeps unfinished features behind switches, and he wanted to see which switches existed, check one, flip it, and clear out an old one, all from his chat with Claude.

Those switches are feature flags, and managing them is one of the actions the Railway connector in the Claude marketplace gives Claude. Four of the connector's tools deal with them: `get-feature-flag`, `set-feature-flag`, `list-feature-flags` and `delete-feature-flag`. The list tool is the only one with a plural name. Kofi's four tasks line up with the verbs in those names: list for the overview, get for a single flag, set for the change, and delete for the cleanup. Across the Railway connector, destructive actions are gated behind explicit confirmation, and Claude works only within the projects and workspaces Kofi's Railway account can access.